Sandra manages laptops for two hundred developers at a retailer. Many of them run coding sessions on their own machines from the Code tab in Claude Desktop, and she wants everyone on the same proxy configuration without emailing instructions to each person.

Claude Code's managed settings fit this job. To set proxy variables or `NO_PROXY` (the list of hosts that bypass the proxy) for an organization's local Code tab sessions, Sandra adds them to the `env` block of the managed settings and deploys those through MDM or as a file. Developers need Claude Desktop v1.44121.0 or later.

On computers with no Claude Code managed settings yet, she also sets `parentSettingsBehavior` to `"merge"`, so that the policy Desktop passes to sessions still applies. Creating a managed settings file on Windows also takes away developers' WSL sessions until she allows them.